**Where to look when a browsing request gets no reply from Claude**

The Messages API turned the request away and no browser call was issued. Start by confirming that the `model` supports `browser_toolset_20260801`. Next inspect the toolset entry for options it doesn't accept. Then go through each member `tool_use` and `tool_result` block in the history, older turns included, because the Claude API validates all of them. A fault in any of those three places produces the same response for the browser use tool: an `invalid_request_error`, returned ahead of any work by Claude.